Sometimes a user asks how a contract clause evolved and the answer is that no amendment ever touched it. In that case the report should say that the provision has not been modified by any amendment and that the original language controls, citing the section, the base agreement and that agreement's date. This short statement is prescribed for the provision trace, Mode 2 of amendment-history, a skill in the commercial-legal plugin of Anthropic's claude-for-legal repository.